**Values of `product` in Get Connector Usage**

The `product` field in rows from the beta Get Connector Usage endpoint of the Claude API (`GET /v1/organizations/analytics/connectors`, Claude Enterprise plan, `read:analytics` scope) holds one of five values: `chat`, `claude_code`, `cowork`, `office_agent` or `chat_cowork_unified`. The last stands for Chat and Cowork unified, meaning Cowork's features inside claude.ai chat. All five are the canonical Cost & Usage product names. The field is returned only when the request uses `group_by[]=product`.